# Decision guide: what is my Claude Code cloud session telling me?

Claude Code cloud sessions run your task on cloud infrastructure, inside a cloud environment that may include a setup script. Match what you see to a row before changing anything.

| What you see | What it means | What to do |
| :- | :- | :- |
| `claude --cloud` prints "Could not create a cloud environment" | Automatic creation of a default environment failed | Add one from the environment selector at claude.ai/code |
| `claude --cloud` prints "No cloud environment available" | The CLI is older than automatic creation | Add one from the same selector |
| The setup script fails on a package install | The registry may be outside your network access level | Check the level: **Limited** with **Allow package managers** checked covers most package managers, and **None** blocks their public registries |
| New sessions stall on the setup script step, or end in a generic container error before the script finishes | The script is likely over the roughly five-minute budget for building the environment cache | Trim it until it reliably completes in under five minutes |
| The session kept working after you closed the tab | Closing the tab or navigating away doesn't stop a session | Let it finish the current task, after which it idles |

Two qualifications apply. In an organization that has turned off personal environments, the answer to the first two rows is to choose an organization-shared or self-hosted environment. For the last row, if you no longer want the session in your list, use the sidebar to archive it, which hides it, or to delete it.